**We have a Java agent whose test tool runs for minutes. I assumed we'd have to flag that tool's definition as asynchronous. What's the Java setup?**

Your tool's definition stays as it is. With async tools on the Claude Messages API, a call becomes async through the `tool_result` that you send: call `.status(ToolResultBlockParam.Status.RUNNING)` on `ToolResultBlockParam.builder()`, then send the final result later.

You do add one tool, the wait tool, which Claude calls when it has nothing else to do until a result arrives. The Claude Java SDK builds it, and a client with 10 retries, like this:

```java
ToolUnion.ofWaitTool20261101(WaitTool20261101.builder().maxWaitSeconds(600L).build())

AnthropicOkHttpClient.builder().fromEnv().maxRetries(10).build()
```

Note the long literal `600L` passed to `maxWaitSeconds`. The higher retry count helps keep a brief API overload from ending the loop during a running call.